Memory stores, vaults, deployments, environments, sessions and agents are in beta on the Claude API, and calls to them carry an `anthropic-beta` header. From the shell, the Anthropic CLI (`ant`) fills in the right value automatically; supply one only to override it, through `--beta <header>`. What you do write is the `beta:` prefix in front of the resource name, as in `ant beta:agents retrieve --agent-id agent_01...` or in this listing of a session's events:

```sh
ant beta:sessions:events list --session-id session_01...
```